To bring older webhook endpoints under the customer-managed encryption key of your default workspace, make two Admin API requests per endpoint. This concerns Claude API organization webhooks (beta) created before the key took effect.

```
POST /v1/organizations/webhooks/{webhook_endpoint_id}
POST /v1/organizations/webhooks/{webhook_endpoint_id}/regenerate_signing_secret
```

The update moves `name` and `description`, and the second request moves the signing secret. A value whose request you skip stays protected by Anthropic's key, and you can't detect that by reading the endpoint, since none of its fields names the protecting key.